An invoicing assistant asks Claude to fill in a long list of line items through a function that the app runs. Occasionally the function call arrives half-written, because the response ran out of room partway through.

The Claude Messages API reports this as `stop_reason: "max_tokens"`, meaning the request's output limit was reached. When the truncated response contains an incomplete `tool_use` block (the block that holds a tool call), retry with a higher `max_tokens` to get the whole call. For requests without strict tools, inspect the last content block and resend the same `messages` and `tools`, as in this Python code:

```python
if response.stop_reason == "max_tokens":
    last_block = response.content[-1]
    if last_block.type == "tool_use":
        response = client.messages.create(
            model="claude-opus-5-6",
            max_tokens=4096,  # Increased limit
            messages=messages,
            tools=tools,
        )
```

Strict tools need a retry after any `max_tokens` stop. With Resumable Messages (beta) enabled, that feature's steps replace this pattern.